Selecting a tracer provider and recording content are separate settings in the Anthropic PHP SDK, and they are written at different nesting levels of one OpenTelemetry option. The provider, an object such as an `OpenTelemetry\SDK\Trace\TracerProvider`, goes directly in the outer array under `tracerProvider`. Content recording is one level deeper: the value `'content'` is assigned to `contentMode`, which is wrapped in an array under `traces`. The outer array is then handed to the client as `openTelemetry`.

```php
$client = new Client(
    openTelemetry: ['tracerProvider' => $tracerProvider, 'traces' => ['contentMode' => 'content']],
);
```